Every month, the communications lead at a wildlife charity asks Claude to summarize field reports, build a donor newsletter from them and match the house tone, all in one message. When the tone is right the summary feels thin, and when the summary is thorough the tone drifts.

Her request asks Claude to attend to three things at the same time. A chaining workflow addresses this by splitting a large task into smaller, sequential requests, and one of its key benefits is that each request keeps Claude focused on one aspect of the overall task.

She can send a first request concerned only with summarizing the reports, a second concerned only with arranging that summary into a newsletter, and a third concerned only with tone. Each request takes the previous result as its material and states a single goal.